**`launch.json` dev servers in Auto and Bypass permissions modes**

Starting a dev server from `launch.json` in a Code session came under an approval step in Claude Desktop v4.4212.0 (2026-10-29), for third-party (3P) deployments. The session asks before starting the server in Auto and Bypass permissions modes. This applies where shell commands are limited, either by Claude Code's sandbox, which is the default on macOS, Linux and WSL, or by deny or ask rules in managed settings.